**How to list pauses, resumes and on-demand runs of an agent deployment**

This procedure uses the Claude API compliance activity feed, `GET /v1/compliance/activities`, to see when an agent deployment on the API platform was stopped, resumed or run on demand.

1. Choose the activity types. A pause is recorded as `platform_agent_deployment_paused`. A resume is recorded as `platform_agent_deployment_unpaused`, whose object is named `PlatformAgentDeploymentUnpaused`. An on-demand run is recorded as `platform_agent_deployment_run_triggered`.

2. Pass those values in the `activity_types[]` query parameter, which filters by type. It cannot be combined with `exclude_activity_types[]`.

```
GET /v1/compliance/activities?activity_types[]=platform_agent_deployment_paused&activity_types[]=platform_agent_deployment_unpaused&activity_types[]=platform_agent_deployment_run_triggered
```

3. Keep paging until `has_more` is `false`. A page can hold fewer than `limit` activities while `has_more` is still `true`.

4. Select the deployment you care about. Every `platform_agent_deployment_*` activity has a required `deployment_id` string such as "depl_01HX...". On a run-triggered activity it names the deployment that was run. This plain Python function filters the collected `data` items:

```python
def events_for(activities, deployment_id):
    return [a for a in activities if a["deployment_id"] == deployment_id]
```

5. Allow for a missing workspace. These activities include `workspace_id`, but the field is optional and can be null. A report grouped by workspace needs a bucket for events that have none, so read the value with `a.get("workspace_id")` rather than `a["workspace_id"]`.